**A pairing session: getting Claude API spans under a Java application span**

Two developers were adding OpenTelemetry tracing to a Java job that summarizes issues with Claude.

**Mara:** I want the Claude API's span to appear inside our own trace. What links them?

**Dev:** The Anthropic Java SDK call has to run while one of our spans is current. A span is one recorded unit of work. We start ours, make it current around the call, and end it in `finally`.

```java
Span span = tracer.spanBuilder("summarize_issues").startSpan();
try (Scope scope = span.makeCurrent()) {
    // ... send the session event ...
} finally {
    span.end();
}
```

**Mara:** And what does the trace look like afterwards?

**Dev:** Three levels deep. `summarize_issues` is outermost, the SDK span is inside it, and the API span is inside the SDK span.

**Mara:** We assemble `OpenTelemetrySdk` in code. Is anything missing from that?

**Dev:** A propagator, the piece that carries trace context in headers. Built in code, OpenTelemetry for Java registers none, so the builder needs this line:

```java
.setPropagators(ContextPropagators.create(W3CTraceContextPropagator.getInstance()))
```

**Mara:** One older module calls the Claude API over raw HTTP and never touches the SDK.

**Dev:** That module has to put the active span's trace context into the request headers itself. The same applies to any client other than the Anthropic SDK. With `requestBuilder` as the HTTP request builder, the call is:

```java
W3CTraceContextPropagator.getInstance().inject(Context.current(), requestBuilder, HttpRequest.Builder::header);
```